Optibot Code Review, a plugin for Claude Code, delivers line-specific feedback with file paths and actionable fix suggestions, according to its Claude marketplace listing. Every review that Optibot runs produces a summary of the changes along with file-level inline comments. Each review also tracks the user's daily usage quota.